The `cold-start-interview` skill of Anthropic's `legal-clinic` plugin (GitHub repository anthropics/claude-for-legal) includes an ethical precondition on how privileged and confidential material is handled. It names five points for a law school clinic to cover: what gets pasted into sessions, where outputs are stored, who has access, how long material is retained locally, and how student turnover affects access. The clinic is then to document the data-handling rules that it expects students to follow. This is confirmed before any student uses the plugin on a real client matter.